Logs from a delivery-route planner show events of type `agent.thinking` arriving with no reasoning text in them. The developer suspects that his parser is dropping a field, and he also wonders why the agent is thinking at all, since he never asked for it.

Both observations match how Claude Managed Agents works. Extended thinking is one of the built-in session features and is on by default, so a session needs no setting to get it. The `agent.thinking` events in the session's event stream exist to signal thinking progress, and they carry no thinking content. His parser is losing nothing.

A sensible use in the dispatcher's screen is a status line such as "Planning routes…" driven by these events, which tells staff that the agent is working. A feature that displays the reasoning itself cannot be built from `agent.thinking` events, because the text is not in them.